**Q: I've got some ordinary Python helper functions. What's the least work needed to let a Claude-powered LlamaIndex agent call them?**

Wrap each one with `FunctionTool.from_defaults`. The Claude Cookbook's LlamaIndex ReAct agent tutorial (March 2024) writes plain Python functions with type hints and a docstring, then passes each function as the `fn` argument:

```python
from llama_index.core.tools import FunctionTool

def add(a: int, b: int) -> int:
    """Add two integers and returns the result integer"""
    return a + b

add_tool = FunctionTool.from_defaults(fn=add)
```

A `multiply` function is wrapped the same way, as `multiply_tool = FunctionTool.from_defaults(fn=multiply)`. The wrapped objects are the tools that go into the list given to `ReActAgent.from_tools`.